Twenty separate calls, glued together by a script, currently produce a sailing school's course manual. The developer would prefer that Claude write the whole book-length draft as one response.

Extended output, a beta feature on Claude Platform, is made for this. It lets a single-turn response reach 300,000 output tokens, which suits book-length drafts, technical documentation, exhaustive data extraction, large code scaffolds, and long reasoning chains.

Two conditions shape the design. First, extended output works only on the Message Batches API, the asynchronous way to submit Messages requests, so the manual must be requested in a batch with the beta header `output-300k-2026-03-24`. Second, the model must have a batches ceiling in the output limits table. Claude Opus 5.5 can be asked for extended output. On Claude Opus 5.6 and Claude Sonnet 5.6, a request for more than 128,000 output tokens fails.